On a Saturday, the on-call engineer for a sports league's match-recap service saw Claude calls misbehaving. She had shell access to the host but no quick way to rebuild the Java application, so adding diagnostic code was out of reach.

The Anthropic Java SDK has logging of its own, and an environment variable controls it, so no code has to change. Setting `ANTHROPIC_LOG` to `info` enables logging:

```bash
export ANTHROPIC_LOG=info
```

If that output doesn't show enough, the value `debug` produces more verbose logs:

```bash
export ANTHROPIC_LOG=debug
```

She can set the variable in the environment that launches the recap service, begin with `info`, and move to `debug` when she needs more detail about what the SDK is doing.